An architect received a package from her firm's IT team that lets Claude read drawings saved on her workstation. She opens Claude in a browser tab and can't see where it would go.

What she has is a desktop extension, also called a local connector. It runs a Model Context Protocol (MCP) server on her own computer instead of on the internet. Desktop extensions work in the Claude desktop app, and she has to be signed in to claude.ai there. So the fix is to open Claude Desktop on the workstation, sign in to her claude.ai account, and install the extension in that app. If she instead had the URL of a remote MCP server, she would add it as a custom connector by URL.